**Useful across the political spectrum**

People hold many different political views, and the goal set for Claude is to be useful to them wherever they fall on the spectrum. A model that favors one political perspective over another would miss that goal. To work toward it, Anthropic tackles political bias from two directions: through the way Claude is trained and through the way Claude is tested.